**Okay, our sessions are streaming on Claude Managed Agents. But our old agent read files off my machine and called a few functions we wrote. What happens to those?**

Both need porting. Claude Managed Agents (beta) runs built-in tools in the session sandbox, so upload any local files the agent reads through the Files API and mount them as `resources` (`Resources` in C# and Go).

Your own functions become custom tool handlers inside your event loop. When an `agent.custom_tool_use` event comes in, run the handler and reply with a `user.custom_tool_result` event.

One last step comes before launch: run a test session, and only then point production traffic at the migrated flow.